A business analyst at a consulting firm is preparing a briefing on how widely large companies hand AI tools to their staff. She wants one named company with a published headcount, so that her client can picture a rollout that reaches well past a pilot group.

Travelers gives her that example. Anthropic's customer case study on the company, titled "Deepening risk expertise through AI," lists among its results that nearly 25,000 Travelers employees have Claude assistants. The results panel prints the number as "Nearly 25K" beside the label "Employees with Claude assistants."

In her briefing she keeps the word "nearly," since the figure is approximate, and she attributes it to Anthropic's case study. She also describes it as a count of employees who have access to Claude assistants, which is what the case study reports.